An operations analyst has just exported his data from Claude in Office. He assumes the folder holds nothing but old chats and is about to drop it on the team's shared drive.

The folder holds more than chats. An export of Claude Office add-in data contains sign-in credentials and connector tokens as well as conversation text. For that reason the README of the claude-for-msft-365-install plugin, in Anthropic's anthropics/financial-services repository, says to "treat the output folder as a secret." Its macOS example wraps the export in `umask 077` and writes to the home directory:

```bash
(umask 077; ./scripts/export-addin-data.sh --out ~/claude-export)
```

The warning concerns the output. The export scripts themselves are read only: they never modify, move or delete anything in Office, and they write only to the named folder.